**One of my Claude Academy courses has a "Personal" label on it. What does that mean, and does my company get credit for it?**

Claude Academy marks a course "Personal" when two things are both true: you took the course while signed in with a personal Claude account, and you're also a member of a Team or Enterprise organization. The label tells you where that course is attributed.

As for your company, the answer is no. A course marked "Personal" doesn't count toward your organization for as long as it stays personal.